# Checklist: taking a compacting assistant from Amazon Bedrock to Azure-hosted Microsoft Foundry

Use this list when an assistant depends on compaction and preserved thinking, the Messages API beta in which thinking blocks in turns kept after an API-written summary can stay valid. The two platforms each support four models for it, and the lists overlap in three.

1. **Write down the current model.** On Amazon Bedrock the supported choices are Claude Fable 5.1, Claude Opus 5.5, Claude Sonnet 5.5 and Claude Haiku 5.5.
2. **See whether it carries over.** Claude Opus 5.5, Claude Sonnet 5.5 and Claude Haiku 5.5 appear on both platforms, so those three need no model change.
3. **Stop if the model is Claude Fable 5.1.** It is Bedrock's fourth model and is not listed for Microsoft Foundry (hosted on Azure). Every other platform supports it: the Claude API, Claude Models on Google Cloud (Google managed), Microsoft Foundry (hosted on Anthropic) and Claude Platform on AWS.
4. **Don't look for another Fable or a Mythos model as a stand-in.** The Azure-hosted option lists nothing from either family.
5. **Note what the move adds.** The fourth Azure-hosted model is Claude Sonnet 5.6. Amazon Bedrock is the only platform that lacks it for this feature.
6. **Consider the other hosting option.** Microsoft Foundry (hosted on Anthropic) covers the same four models as the Azure-hosted option plus five more: Claude Fable 5.2, Claude Fable 5.1, Claude Mythos 5.2, Claude Mythos 5.1 and Claude Opus 5.6. A team that must stay on Claude Fable 5.1 and wants Foundry should pick this one.
7. **Plan for beta status.** The feature is in beta on Amazon Bedrock and on both Foundry options.